SEP-1024 sets a requirement for Model Context Protocol (MCP) clients that offer one-click installation of local servers: the client must show you the exact command before that command runs. The requirement has a limit. A consent dialog helps only a person who knows what to look for in the command, and approving it launches an ordinary process with your account's access.